**We have issuers registered for staging and prod SPIRE. Does it matter which `issuer_id` goes into a new Claude API rule?**

Yes. Bind the federation rule to the issuer that owns the SPIFFE IDs the rule matches. Every SPIRE trust domain has its own signing keys and its own OIDC Discovery Provider, the helper that publishes those keys, so each domain is registered with Anthropic as a separate federation issuer.

A rule whose `subject_prefix` starts with `spiffe://prod.example.com/` takes the `fdis_...` ID of the issuer registered for the `prod.example.com` trust domain. A rule for staging's SPIFFE IDs takes the staging issuer's ID.